**Where do I click to open Analytics Chat in Claude?**

It takes two selections. First choose Analytics in the left sidebar of Claude, then choose the Analytics Chat tab. From there you can ask Claude plain-language questions about your organization's usage, such as which groups are most active. The feature is generally available on the Claude Enterprise plan and is on by default. You have access if you can see the All activity view under Analytics.